**Design note: a minimal research team on Claude Managed Agents**

*Shape.* The team uses two models through the Managed Agents beta API. A frontier orchestrator (`claude-fable-5-1`) gets no tools; its only capability is a `multiagent` block that lists the worker. The worker (`claude-sonnet-5-5`) is limited to `web_search` and `web_fetch`. This is the cheapest arrangement that is still a useful multi-agent team. The orchestrator never reads a raw page, and each design decision below follows from that limited view.

*Decision 1: describe the worker in the orchestrator's prompt.* The server does not show the orchestrator the workers' prompts. Whatever it needs to know about how a worker behaves has to be written, accurately, into its own prompt. The cost advantage of the pattern depends on that description being right.

*Decision 2: verify the premise as well as the facts.* A verification standard reaches only what has been written into it. The Claude Cookbook orchestrator-pattern authors saw this on one run: the team and a solo frontier agent each checked all twenty facts against nps.gov, but each took its list of parks from model memory. Kings Canyon, which is #12 by area, ended up at #10, a position held by Great Smoky Mountains. The facts had been audited and the question decomposition had not. When the decomposition matters, the design spends one extra delegation on a worker that confirms it.

*Decision 3: restrict the team to fact-finding.* Workers return distilled findings. If a task calls for frontier judgment on the raw material, as subtle document analysis does, the cheap reader's summary may drop precisely the important part. Such tasks fall outside this design.